The verbs `Create` and `Delete` do not appear in the IAM actions for external keys on Claude Platform on AWS. A `DELETE` on `/v1/organizations/external_keys/{id}` is authorized by `DisableKey`, and a `POST` to `/v1/organizations/external_keys` by `RegisterKey`. Reading one key (`GET /{id}`) needs `GetKey`, changing it (`POST /{id}`) needs `UpdateKey`, and a `GET` on the collection needs `ListKeys`. Policies name these actions in the `aws-external-anthropic` namespace, and CloudTrail logs their use under Management events.